The Verification Portal, Anthropic's site at `portal.anthropic.com`, is the usual starting point for linking an AWS account or Google Cloud project so that end customer user profile IDs are recognized on its Claude requests. An admin or owner of the organization that creates the user profiles opens **Linked accounts** and starts the link. One case begins elsewhere. An AWS account meant to have Enterprise Frontier Safeguards or zero data retention (ZDR) always has its link started from AWS, and the Anthropic account team explains how.